**The message list sent to Claude on Amazon Bedrock**

The message list is the conversation history included in a request to Claude on Amazon Bedrock. It should contain all previous exchanges, meaning both the user's messages and the assistant's responses. A request might carry these three entries:

- user: "What's 1 + 1?"
- assistant: "1 + 1 is 2."
- user: "And 3 more?"

Given this complete context, Claude can understand that the last message asks it to add 3 to the previous result of 2.